A contractor named Mei has inherited a video-capturing Zoom bot and is moving it to a newer SDK build. She notices that a call for receiving a participant's stream now seems to want a different number of arguments, and she wonders whether this is a known kind of problem.

It is. Method signature changes appear in the list of common breaking changes in the Zoom plugin's guide to the Meeting SDK for Linux. The guide's example is `subscribe(user_id)` turning into `subscribe(user_id, type)`. The two-argument form shows up in its video recording pattern:

```cpp
video_renderer->subscribe(user_id, RAW_DATA_TYPE_VIDEO);
```

The mitigation the guide names for this category is to check return codes. The Zoom plugin is partner-built and lives in the anthropics/knowledge-work-plugins repository on GitHub.